"You don't have to overhaul anything. Just try automating one thing you'd rather not do." Employees at Jamf who were skeptical of Claude received this message, which was kept low-stakes on purpose. According to Anthropic's customer story, the Apple device management company approaches people according to how ready they are, using a framework of four personas. That framework belongs to "Work on What Matters," the internal campaign behind Jamf's Claude Enterprise rollout.